Kenji, a backend developer, keeps a small plugin in his project's `.claude/skills` folder that runs a hook and starts an MCP server. One day neither runs in his Code sessions, `/plugin-authoring` is unavailable, and yet the plain skills in the same folder behave as before. The pattern matches a setting from his administrator: `userPluginMarketplacesEnabled` set to `false` in Claude Desktop on third-party (3P), which stops users from adding or using their own marketplaces.

The key has further effects in Code sessions. In Claude Desktop 6.28899.2 or later, plugins in `.claude/skills` folders don't load, so their hooks and MCP servers don't run. Plain skills in those folders still load. The `/plugin-authoring` command is off as well. Kenji's files aren't broken, so the person to talk to is his administrator.